**Q: One of our in-house skills failed the security scan in Claude Desktop. Is there an admin setting that allows it anyway?**

There is. Claude Desktop v20.24353.0 (2027-01-05) added the managed configuration key `skillScanningAllowedFingerprints`, an array of strings that allows skills and plugins that failed the security scan. In JSON configuration (a local file or bootstrap remote configuration) it sits under `workspace`.

That release added two more keys to the same block, both booleans: `projectMessagingEnabled` allows projects to message each other, and `allowManagedHooksOnly` allows managed hooks only.

```json
{
  "workspace": {
    "skillScanningAllowedFingerprints": ["<string>"],
    "projectMessagingEnabled": true,
    "allowManagedHooksOnly": true
  }
}
```

For plist or registry deployment, the MDM keys have these same three names.